Claude Haiku is ideal for user-facing applications that need real-time interactions, because it is Claude's fastest model family. Extended thinking, which lets Claude Haiku 4.5 think through harder problems once a developer enables it with a token budget, is best kept in reserve for the occasional harder task. Haiku will not decide by itself how much reasoning a request needs.